**Giving each engagement default state without overwriting it**

To give a new engagement empty notes and an empty form draft while leaving existing entries untouched, the Zoom Contact Center web example in Claude's partner-built Zoom plugin (anthropics/knowledge-work-plugins) checks for the ID before writing. A missing ID receives `{ notes: "", formDraft: {} }`, and in either case the stored entry is returned. The active engagement is tracked in `currentEngagementId`, the entries sit in a `Map` keyed by engagement ID and named `stateByEngagement`, and the function that does the check is `ensureState(id)`:

```javascript
const stateByEngagement = new Map();
let currentEngagementId = "";

function ensureState(id) {
  if (!stateByEngagement.has(id)) {
    stateByEngagement.set(id, { notes: "", formDraft: {} });
  }
  return stateByEngagement.get(id);
}
```